**Connector Server URL field**

**Server URL** is the field of a Claude for Government connector that holds the address of the server's MCP endpoint. MCP, the Model Context Protocol, is the standard way a service publishes tools that Claude can call, and a connector links Claude to such a service. The value must begin with `https://`. It also has to be the address the server answers on, not one that redirects to it.